**I changed effort and the thinking stayed the same**

*Doesn't effort control how deeply Claude thinks? I've tried different effort settings on Claude Opus 4.5 with extended thinking enabled, and the thinking doesn't respond the way I expected.*

You're adjusting the wrong control for this mode. Under extended thinking on the Claude API (thinking type `"enabled"`), the depth of thinking comes from the budget, so the value to change is `budget_tokens`.

Effort still has a role on Claude Opus 4.5 (`claude-opus-4-5-20251101`): it shapes the whole response and works together with the budget. When what you want to alter is specifically the depth of thinking, though, edit `budget_tokens`. Pick the value before a conversation starts if you rely on caching, because changing it makes cached messages miss.